**My site has no llms.txt file. I figure the audit just skips over that, since hardly anyone has one?**

It doesn't skip it. The audit checklist for the seo-ai-visibility skill in Anthropic's Small Business plugin agrees that `/llms.txt` is usually absent, but it treats the absence as a finding, meaning an item that gets recorded and scored. The checklist handles other missing things in a similar way. Claude is told to name anything it could not reach during the crawl. If a page linked from your main menu returns a 404, the error for a page that is not found, that counts as a finding in itself.